To have an organization's mods run after all the mods a user has installed in Claude Code, set `appendPlugins` in user or managed settings. Channel plugins that can push messages follow a default allowlist, and an organization can swap in a different list with `allowedChannelPlugins`. That allowlist key is narrower in scope: only organization-deployed managed settings accept it.